`sign_out`, found under `client.beta.organization.users` in the Anthropic Python SDK, signs a Claude Enterprise member out of Claude everywhere using a beta Claude Admin API endpoint. The member's `id`, as returned by the member list, is passed in, and the underlying HTTP request carries no body. On success the status is 200 and the payload is the member's `user` object, with `role` and every other field as they were before.

```python
import anthropic

client = anthropic.Anthropic()

user = client.beta.organization.users.sign_out("user_01AbCdEfGhIjKlMnOpQrSt")

print(f"id: {user.id}")
```